The `anthropic-beta` header and the `thinking.block_binding` request field let models keep their earlier thinking when a self-hosted Claude Managed Agents server calls them. If the server's model calls pass through a model gateway that you run, the gateway must forward both in Claude API requests, and it must forward the header whole. Configure this on the gateway before you restart your servers with the new settings.